A brewery's taproom-inventory assistant is built by one developer, who plans to make an Amazon S3 bucket first and work out later how Anthropic gets into it. He isn't sure what form that access takes.

In customer-owned storage, an Enterprise Frontier Safeguards (EFS) beta feature that keeps a workspace's Sealed Safety Data in a bucket in your own cloud account, Anthropic's access comes from roles that you create. The bucket isn't the first step. The order for Amazon S3 is:

1. Update your cloud organization's policies to allow access from select external accounts.
2. Create the bucket and its encryption key.
3. Create the roles that give Anthropic access to the bucket.
4. Connect the bucket in the Claude Console and test the setup.

He can use the bucket in a workspace once that test passes.